**The `geo` parameter of Update External Key**

`geo` is an optional body parameter of the Claude API's Update External Key endpoint, and it sets the data residency geo of a CMEK external key config. It accepts `"us"` or null; `us` is the only supported geo. The value can be changed only while no workspace references the config, since it becomes fixed as soon as one does. Leaving `geo` out of the request keeps the current value.

```json
{"geo": "us"}
```